Priya took over her research lab's plugin repository on GitLab and needs to redo its webhook, but nobody kept the token that claude.ai issued. The repository is a marketplace that organization sync distributes to members, using a GitLab configuration (public beta). Replacing the webhook gives her a new token and disables the old one.

1. Open the marketplace from **Marketplaces** in **Organization settings** and select **Configure webhook** beside **Sync automatically**.
2. Select **Remove webhook**, which closes the dialog.
3. Select **Configure webhook** again, then **Enable webhook**. A new token appears, and Claude shows it only once.
4. In the GitLab project's **Settings > Webhooks**, delete the old webhook and add a new one with the URL and token from the dialog.

She turns on **Push events** for the new webhook and saves it, so that pushes to the default branch sync the marketplace.